The security review GitHub action for Claude Code analyzes every pull request (PR) when it is opened. After it has been configured, the action triggers automatically on new pull requests and reviews the code changes for security vulnerabilities. Any concerns that it finds are posted as inline comments on the PR, and those comments include recommendations for fixes. Anthropic introduced the action on August 6, 2025.